Inside Claude Desktop, a fleet management service shows mechanics an interactive page of vehicles. Its refresh button works, but the button that assigns a repair fails for everyone. Gus, the tenant administrator, confirms that he switched the assign action on.

That listing is the cause. The page is a widget shown by a Claude for Government connector, the link to the service's MCP server. A widget can use two kinds of tool without asking the member: one left unlisted in **Tool policy**, or one that shows the **Widget tool** badge and is switched on. It can't use any other listed tool, so a button that needs one fails. Gus's assign tool is listed and has no badge. To let widgets use it, he removes its row. Doing so also removes his rule, which had required approval on each use.